Tidying a draft AI regulation review for circulation, a procurement lawyer is tempted to delete the bracketed labels beside each citation or merge them into one general caution.

The reg-gap-analysis skill, in the AI Governance plugin of Anthropic's claude-for-legal repository, instructs Claude never to strip or collapse those tags, since each shows where a citation came from. Citations retrieved by a tool keep their source tag: `[Westlaw]`, `[EUR-Lex]`, `[regulator site]` or the MCP tool name. Web-search citations remain `[web search — verify]`, and citations the user supplied remain `[user provided]`. Citations from model knowledge are split into `[settled]`, `[verify]` and `[verify-pinpoint]`.

The skill's rationale is that this tiering surfaces the real verification work, because "a reader who verifies everything verifies nothing."